**Inherited a service that sends `context_management` to Claude. What am I looking at, and what else can go in there?**

*The request has an `edits` list with something called `compact_20260112`.*

That object turns on threshold compaction, a beta feature of the Claude Messages API (beta header `compact-2026-01-12`) that summarizes older context automatically once the input grows large enough. One edit object inside `context_management.edits` holds the whole configuration:

- `type` (string, required): must be `"compact_20260112"`.
- `trigger` (object, optional): when compaction fires. The default is `{"type": "input_tokens", "value": 150000}`.
- `instructions` (string, optional): your own summarization prompt, which fully replaces the default one. The default is `null`.
- `pause_after_compaction` (boolean, optional): whether the API stops after generating the summary. The default is `false`.

Any optional field your predecessor left out is running on its default.